Dmitri maintains a fitness studio's television app. He asks Claude to run it on a simulated TV and gets an error ending in `isn’t supported. Use an iPhone or iPad simulator instead.` He nearly concludes that Claude handles only phones and tablets.

That error is a cue to update the desktop app. The iOS Simulator pane in Claude Code Desktop, in public beta on macOS, can test a tvOS app on an Apple TV simulator and a visionOS app on an Apple Vision Pro simulator. Both need Claude Desktop v18.35363.0 or later, on top of the pane's usual requirements such as macOS 15 or later and Xcode with the iOS platform installed.

Dmitri opens **Claude > Check for Updates…**, updates, and restarts Claude Desktop. He also needs the tvOS simulator runtime and an existing Apple TV simulator.